**Walk me through the token hops between an AKS pod and the Claude API when Entra sits in the middle. Which token does my rule get evaluated against?**

The Entra-mediated path of Workload Identity Federation on Azure Kubernetes Service (AKS) has two hops:

1. The pod takes the Kubernetes-projected service account token from the path in `AZURE_FEDERATED_TOKEN_FILE` and redeems it with a federated `client_credentials` grant at `https://login.microsoftonline.com/<TENANT_ID>/oauth2/v2.0/token`. Microsoft Entra ID returns an access token.
2. The pod gives that Entra token to the Anthropic SDK as the identity token (in Python, through `identity_token_provider`), and the SDK exchanges it for an Anthropic access token.

Your Anthropic federation rule is evaluated against the Entra-issued token from the first hop, not against the projected file. When writing or debugging the rule, decode the Entra token and read its claims.